**Claude API keeps answering 400 when I list the memories in a store. The IDs are valid. What else should I look at?**

Look at the beta headers on that request. A memory store call on the Claude API is refused with a 400 error when it carries `agent-memory-2026-07-22` and `managed-agents-2026-04-01` together, and that applies to `GET /v1/memory_stores/{memory_store_id}/memories` as much as to any other memory store call.

If your code sets beta headers explicitly, swap the value on memory store calls so that `agent-memory-2026-07-22` takes the place of `managed-agents-2026-04-01`, rather than appending it as a second beta. Leave your Managed Agents session calls as they are: session endpoints, attaching a memory store to a session included, use `managed-agents-2026-04-01`. Memory stores, which hold what an agent carries between sessions, are in beta.